Claude via AWS AI Factories is a way for enterprises to run Claude in their own data center. Anthropic announced on Dec 2, 2026, in the claude.com changelog, that it is now available. The offering is limited to enterprises in approved geographies. With this deployment, the inputs sent to Claude and the outputs that Claude returns stay on premises, meaning inside the enterprise's own facility.